Mem is a notebook app listed in the Claude Marketplace, where its listing carries the tagline "The AI notebook for everything on your mind." According to that listing, a user who connects a Mem knowledge base gives Claude the full context of their "second brain," the phrase the listing uses for what a person keeps in Mem.